The Fax.Plus listing in the Claude marketplace illustrates the plugin's use with three sample documents: a signed contract, a patient referral and an insurance form. Fax.Plus is a plugin for sending and receiving faxes from Claude, and the listing says that whichever of these a user is sending, fax communications can be managed directly from Claude without switching apps.